Upgrading the database driver in a log-ingestion service touches far more files than a typical patch. The lead agent's usual three reviewers cannot cover them all, and the developer is considering a client-side loop that slices up the diff.

Claude Managed Agents (beta) offers dynamic workflows for this: a workflow run handles work with many pieces better than a roster of spawned threads does. They are on by default for the `multiagent_20261001` type, and the lead's `system` prompt should say when to start a run:

```
When the change touches more files than three reviewers can cover, start a workflow run that gives each file to a Concurrency reviewer instead.
```

The reviewer is listed in the `workflows` block of the lead's `multiagent` argument, shown here in the Python SDK:

```python
"workflows": {"type": "enabled", "predefined_agents": [reviewer.id],
              "inline_agents": {"type": "disabled"}}
```

Smaller changes still go to three reviewer threads, and no orchestration code is needed.